Emeka has promised his support team a daily error summary starting this week, but his company's identity rules refuse tokens tied to an individual employee. He needs something that runs on a schedule today.

The README of the Sentry triage quickstart for Claude Managed Agents, in anthropics/claude-quickstarts, points to the quickstart's previous revision, which it says works for Sentry organizations that reject user-bound OAuth tokens. That revision did not use MCP. It ran `sentry-cli` in the sandbox against Sentry's REST API, with an `environment_variable` vault credential. The REST API accepts `Bearer` for org auth tokens, whereas Sentry's hosted MCP server takes them only as `Sentry-Bearer`, a scheme the vault cannot send.

From his clone of the repository, Emeka reads the older instructions with:

```bash
git show 97c825e:managed-agents/sentry/README.md
```